**Why Claude apps gateway's Bedrock permissions name two ARN patterns**

Granting only inference profiles, or only foundation models, falls short of what Claude apps gateway needs when Amazon Bedrock is its upstream; the IAM policy must cover both. For a US region, the worked AWS example grants cross-region inference profiles with `arn:aws:bedrock:${AWS_REGION}:${ACCOUNT_ID}:inference-profile/us.anthropic.*` and the underlying foundation models with `arn:aws:bedrock:*::foundation-model/anthropic.*`, where the shell fills in your region and account ID. Outside the US, the ARN prefix must be changed and a `models:` block added with the local inference-profile IDs. Both patterns sit in the policy named `bedrock-invoke`.